Marcus maintains a library catalogue API for a university consortium. Some member campuses use Claude, while staff at others work in different AI assistants and code editors. He hesitates to build anything for Claude because he fears redoing the work for each tool.

An MCP server addresses that concern. MCP, short for Model Context Protocol, is an open-source standard, so a server built on it is not tied to Claude. Any AI assistant or code editor that supports MCP can use the same MCP server. The condition is in those words: a tool must support MCP to use it. Marcus can build one server for the catalogue API, connect Claude through it, and check which of the other campuses' assistants and editors support MCP. Those that do can use his server too.